A grant-application checker on the Claude API has a modest eval, and its developer wants to reserve part of it for an untouched confirmation at the end of her speed-up testing. Splitting it might leave both halves thin.

A measured latency search, which weighs many changes on an eval and reports the numbers from a final re-run, makes that split conditional. Tasks are set aside only if both sets, the one used for the search and the one reserved, keep enough tasks for the percentile she chose to optimize. She settles this together with the decision rules, before the first comparison.

If either set would fall short, nothing is set aside. The final re-run is then a fresh pass over the same tasks, and the report says plainly that this is what was done.